**Q: I've always gotten sources out of Claude by telling it in the prompt to quote the passages it relied on. As far as I know that's the only way, but my responses are long and the bill shows it. Am I missing something?**

Prompting isn't the only route. The Claude API has a citations feature that serves as an alternative to prompt-based citation techniques like yours. The cost you noticed is a known drawback of the prompting approach: it often requires Claude to write out full quotes from the document it intends to cite, which raises the number of output tokens and therefore the price. To use the built-in feature, send your sources as document content blocks with `"citations": {"enabled": True}` (Python syntax), and read the structured citation data that the API returns with the text.